**How to prepare a Messages API request for Claude Sonnet 5.5**

Four details need checking before a request goes to Anthropic's Claude Sonnet 5.5.

**1. Set the model.** In a Messages API call, the ID that selects Claude Sonnet 5.5 is:

```
claude-sonnet-5-5
```

The version number is written with a hyphen in the ID, not with a dot.

**2. Change how up-front thinking is turned off.** Up-front thinking is the reasoning that the model does at the start of a turn, before it responds. To turn it off on Claude Sonnet 5.5, send the following instead of `disabled`:

```
thinking: {"type": "between_tools"}
```

This instruction carries a condition: it applies at high effort or below, so check the request's effort level as well.

**3. Inspect `tool_choice`.** This parameter governs how the model selects among the tools in a request. On Claude Sonnet 5.5, two of its types, `any` and `tool`, return a 400 error. Search existing code for both types and remove them from requests aimed at this model.

**4. Track where thinking blocks came from.** A thinking block is the part of a response that holds the model's reasoning. With Claude Sonnet 5.5, thinking blocks can be sent back only from the account that produced them or from a linked account. An application that replays earlier turns should confirm that the sending account meets one of those two conditions.